**Design note: candidate Claude models for a research-and-report agent**

*Context.* We are building an agent on the Claude API that researches a market, posts progress updates while it works, and delivers a written report. Five models are on the shortlist. This note records what each model's Anthropic prompting guide covers, so that prompt work can be planned per model.

*Claude Opus 5.6.* The guide compares it with Claude Opus 5.5. Three topics match our agent directly: research and long agent tasks, progress updates, and the detail and length of written work. Effort and safeguard refusals complete the list.

*Claude Opus 5.5.* The comparison is with Claude Opus 5. User-facing progress updates are covered, along with effort calibration, prompts written for thinking disabled, safeguard refusals, and tools for complex visual inputs.

*Claude Opus 5.* Relative to prior Opus models, the guide discusses written deliverable length, response length and verbosity, and user-facing progress updates. It also treats task scope and over-verification, subagent control, and self-correction.

*Claude Fable 5.2.* This guide, shared with Claude Mythos 5.2, describes differences from earlier models. Finishing long tasks, final reports, user-facing progress updates, and subagent delegation bear on our design. It further covers effort calibration, approvals, code ownership, caution that builds up, prompts and harnesses designed for earlier models, and safeguard refusals.

*Claude Sonnet 5.6.* Research and long agent tasks appear here, as do progress updates and reports. The other subjects are effort, reducing thinking, unrequested changes, computer use, system prompt rules, formatting instructions, and safeguard refusals.

*Plan.* Progress updates are a topic in all five guides, and safeguard refusals are listed in four, with Claude Opus 5 as the exception. We will draft the progress-update instructions separately for each model after reading its guide.